**Do I really have to register my own OAuth client for every MCP server that we push out to Claude Desktop?**

Not necessarily. Claude Desktop v1.32885.1 (2026-08-18) added a `mode` value called `hosted` to `managedMcpServers[].oauth`, the OAuth setting of a managed MCP server entry. With `hosted`, the app signs in to that MCP server using an Anthropic-hosted client identity in place of a client that you register. Anthropic vouches for the client on each token request.

The sign-in is pinned to the exact issuer URL or URLs that you list in `authorizationServer`, so enter them precisely.

Two conditions apply. The mode requires the Claude.ai sign-in, and it becomes available only after the hosted signer is enabled for your organization.